**Why one skill or command run can reread the whole Claude Code conversation**

Invoking a skill or command in Claude Code can produce a turn with no prompt cache hits at all, after which the session's usual model takes over again on the following prompt. That pattern appears when the turn ran on a different model, since caches aren't shared between models. The cause is the skill's or command's `model` value, when it applies and differs from the session model. The exception is `context: fork`, which sends that value to a subagent with a separate cache.